**Audit before launch on Claude Platform on AWS: our code uses fast mode, server-side `fallbacks` and cache diagnostics. What breaks?**

Fast mode has to go, since Claude Platform on AWS (the Anthropic-operated AWS offering) does not support it.

The other two are unconfirmed rather than ruled out: the docs pages for server-side `fallbacks` and for cache diagnostics do not name this platform. The recommended handling differs between them. For fallbacks, switch to the SDK middleware instead of the server-side feature. For cache diagnostics, which a request opts into with the `diagnostics` object, run a test on Claude Platform on AWS first and let the application depend on them only once you have seen them work.